**Four kinds of copy that bring extra disclosure rules**

Some marketing copy is subject to disclosure rules on top of the ordinary question of whether its claims are substantiated. A testimonial or review does this, and so does influencer content, a display of atypical results ("results may vary"), or an offer built on a free trial, auto-renewal or negative option. Anthropic's claude-for-legal repository calls these four patterns "disclosure overlays" and lists them in marketing-claims-review, a skill of its product-legal plugin.